**Anatomy of a summarize request that uses an uploaded file (Anthropic PHP SDK)**

Two calls are enough to get Claude to summarize a file from PHP. The first sends the file to the Claude Files API and returns an object with an `id`. The second is an ordinary message request that names that ID in its content.

```php
use Anthropic\Core\FileParam;

$file = $client->files->upload(
    file: FileParam::fromResource(fopen('upload_me.txt', 'r'), contentType: 'text/plain'),
);

$message = $client->messages->create(
    model: 'claude-opus-5-6',
    maxTokens: 1024,
    messages: [['role' => 'user', 'content' => [
        ['type' => 'document', 'source' => ['type' => 'file', 'fileID' => $file->id]],
        ['type' => 'text', 'text' => 'Summarize this document.'],
    ]]],
);
```

*The namespace.* The upload goes through `$client->files` and carries no beta header, because the Files API has left beta. This form works on SDK 0.43.0 or later. Older code sends the header `files-api-2025-04-14` and should be moved off it.

*The link between the calls.* `$file->id` is the value that the message request takes from the upload.

*The first content block.* This block has two `type` keys at different depths, and they are easy to swap. The outer one is `document`, the kind of block. The inner one, under `source`, is `file`, meaning that the document comes from an earlier upload. Beside it sits the key `fileID`, spelled with a capital `I` and a capital `D`.

*The second content block.* A `text` block holds the instruction, `Summarize this document.`, and follows the document inside the same `user` message.

*The request settings.* The named arguments `model: 'claude-opus-5-6'` and `maxTokens: 1024` complete the call.